**Reordered keys don't break a fallback credit match**

A serializer that sorts keys or reformats whitespace isn't the reason the Claude API says a retry differs from the refused request, because neither affects the match. With fallback credit (beta, `fallback-credit-2026-07-01`), the mismatch error reads:

```text
fallback_credit_token: request body (including render-shaping fields such as tool_choice/thinking) does not match the original refused request
```

To track down the real difference, log four things: the refused request's body, the retry's body, and the `anthropic-beta` header of each. Then compare them side by side.